Daniel, a tech lead, is reviewing a pull request that hard-codes a strict parser for the replies from Claude's memory-reorganizing jobs. The author argues that any change to the fields would be announced well ahead, as with the other endpoints they depend on.

That assumption doesn't hold for the Claude API's Dreams API, which runs dreams: asynchronous jobs that read a memory store and past sessions and write a reorganized store. The Dreams API is in research preview. Its request and response shapes are volatile and may change without the deprecation period that applies to stable endpoints. This covers calls such as `POST /v1/dreams/{dream_id}/cancel` and the `BetaDream` object that it returns. Daniel can reasonably ask that the parsing be kept in one small module, so that a shape change means one edit.